A rule that refuses chats whenever a retired recipe-scaling tool is offered to Claude looked easy to a developer at a bakery chain. Then he searched the payloads arriving at his checking service and found no tool list at all.

That's how Inference hooks work in a Claude Enterprise organization. The governed requests, the ones sent to the organization's AI security server for an allow or deny verdict, are the inference requests behind a user's conversation or session. System prompts and tool definitions are never part of what is sent. Content that a user provides outside a message might not be inspected either: saved preferences, project instructions, project documents or selected code.

The server can see message text, tool calls and their results, and text extracted from attachments. He rewrites the rule to look for actual calls to the retired tool.